**Tracking progress through a multistep Skill task**

During a long operation, the developer wants to see how far the work has come, and Claude benefits from the same record. An Agent Skill, whose instructions live in a `SKILL.md` file, can meet both needs by supplying a list of unchecked steps. Claude places a copy in its response and marks off each item as the work advances. This device is the workflow checklist, and it is recommended for workflows that are particularly complex.